A market-research agent on the Claude API sends `output_config.task_budget.remaining` on each turn. After the developer adds server-written summaries for long investigations, the summarizing call returns a 400. Removing the field from that one call helps briefly, and then the next ordinary turn returns a 400 too.

The summaries come from on-demand compaction (beta `compact-2026-09-04`), requested with `"compaction": {"type": "summarize"}`, which returns a signed `compaction` block that replaces the summarized messages. The field `output_config.task_budget.remaining` is refused with a 400 in two cases: on the compaction request, and on any request that carries the block.

Since the block stays first in the history on all requests after adoption, the agent has to omit `output_config.task_budget.remaining` from the compaction request and from every following request that includes the block.